How do you keep unlisted workspaces from making any call on a customer-managed encryption key (CMEK) on Claude Platform on AWS, even `kms:DescribeKey`? Edit the two key policy statements for `aws-external-anthropic.amazonaws.com` so that each names the workspaces by full ARN, leaving out none that the key is attached to today. The compartment ID check under `StringEquals` can then stay or go. The edit swaps the sample's wildcard string for an array under `aws:SourceArn`:

```json
"aws:SourceArn": [
  "arn:aws:aws-external-anthropic:<REGION>:<AWS_ACCOUNT_ID>:workspace/<WORKSPACE_ID>"
]
```